Python's `match/case` syntax is one way to branch on result types from the Claude API's Message Batches API, using `match result.result.type:` with a `case` per outcome. It requires Python 3.10 or later. On earlier versions, the same branching is written as an `if/elif` chain. In this example, `client` is an `anthropic.Anthropic()` instance and `message_batch` is a batch created earlier.

```python
for result in client.messages.batches.results(message_batch.id):
    match result.result.type:
        case "canceled":
            print(f"[{result.custom_id}] Canceled")
        case "expired":
            print(f"[{result.custom_id}] Expired - resubmit")
```